Taking over from a colleague who changed teams, a systems administrator wants a list of the keys already set up for compliance access, oldest first. He also hopes the list might show a key's secret so he can reuse it. The Claude Compliance API response from `GET /v1/compliance/organizations/{organization_id}/settings` covers the first wish. Its `api_keys` field is an array of objects listing the Compliance API keys configured for the organization hierarchy. The array is ordered by creation time ascending, so the earliest key comes first and the newest comes last, with no sorting needed on his side. The second wish goes unmet, because key secret values are never included in this response.